While hardening a fantasy-football lineup agent, a Python developer begins wrapping its loop in a handler: if the API refuses to keep the conversation server-side, catch the error, rebuild the request and carry on.

The agent runs in the beta tool runner, so that handler is unnecessary. In SDK releases that ship the message thread helper (Python `anthropic` 2.2.0 or later), the runner uses a message thread by default on platforms that support threads. A message thread is the beta Messages API feature that stores a conversation so that each request carries only new messages, and the refusal is the `thread_unsupported_request` error.

The runner's thread uses the `continue_unthreaded` behavior. After that error, the runner re-sends the same turn without the `thread` field, and every later turn goes without it too. A thread helper that the application creates directly has a different default: there the error reaches the application's code unless `continue_unthreaded` is set.